`determination` is the field that every response to a Safety Case must include. It accepts one of two values, `violation` or `no_violation`, and it states the organization's finding for the Safety Case as a whole. The field belongs to the response request of the Safety Cases API, the beta part of the Compliance API through which a team tells Anthropic what its investigation found.